Checking a model ID comes first for a team that wants retries after Claude refusals billed at cache read prices. The ten supported IDs are `claude-mythos-5-1`, `claude-mythos-5-2`, `claude-fable-5`, `claude-fable-5-1`, `claude-fable-5-2`, `claude-sonnet-5-5`, `claude-sonnet-5-6`, `claude-opus-5`, `claude-opus-5-5` and `claude-opus-5-6`. The Claude Platform feature that covers them is fallback credit. It has beta status, so requests opt in with the beta header `fallback-credit-2026-07-01`.